**Design note: a warehouse schema for Claude organization data**

We load Claude Admin API and Claude Enterprise Analytics API responses into database tables. The loader sends `anthropic-version: 2026-10-21`, and the columns follow the field names of that version.

**Table `api_keys`.** The workspace column is filled from `scope.workspace_id`, since version `2026-10-21` stopped returning `workspace_id` on API keys. The column is nullable because an organization-scoped key has no `scope.workspace_id`. Null is never used to mean "default workspace": a key in the default workspace carries that workspace's ID like any other.

**Table `rbac_groups`.** RBAC (role-based access control) groups lost `roles` in that version, so the loader stores `role_ids`.

**Table `rbac_members`.** Rows join to their group through `rbac_group_id`, the replacement for `group_id` on group members. When our tooling removes a member, it locates the row to delete using `rbac_group_id` from the removal response, which dropped `group_id` as well.

**Tables `usage_by_user` and `cost_by_user`.** Both per-user Analytics reports identify the person through `actor.email_address`. The earlier `actor.email` field was removed from each of them.

**Table `activity`.** The loader reads `data` from the activity summaries response, which no longer has `summaries`.

```python
key_workspace = key.get("scope", {}).get("workspace_id")
group_roles = group["role_ids"]
member_group = member["rbac_group_id"]
user_email = row["actor"]["email_address"]
activity = response["data"]
```